**Exposing a C# method as an MCP tool**

Turning a C# method into a tool on a Model Context Protocol (MCP) server starts with attributes from the MCP C# SDK. Mark the method with `McpServerTool` plus a `Description`, and mark its containing class with `McpServerToolType`:

```csharp
[McpServerToolType]
public sealed class MathTools
{
    [McpServerTool, Description("Add two numbers together.")]
    public static double Add(double a, double b) => a + b;
}
```

The class is then registered on a server that uses the HTTP transport by passing it as the type argument of `WithTools`:

```csharp
builder.Services.AddMcpServer().WithHttpTransport().WithTools<MathTools>();
```